Pictures arrive at a bicycle repair shop's quoting tool from three directions: customers attach photos to a form, the parts supplier publishes diagrams on the web, and the shop keeps its own reference chart of brake types. The developer wonders whether all of them must be converted to one form before Claude can look at them.

They don't. The Claude Messages API accepts an image through any of three source types, named in the `type` field of the image block's `source` object:

- `base64` puts the encoded picture data in the request, which suits the form attachments.
- `url` gives a web address, which suits the supplier's diagrams.
- `file` refers to an image uploaded through the Files API, which can hold the shop's chart.

The developer picks one source type for each image. Supported media types are `image/jpeg`, `image/png`, `image/gif`, and `image/webp`.